**Telling Claude Code "you're not done yet"**

Sometimes Claude Code tries to wrap up its turn while a required condition is still unmet. A hook, a piece of deterministic code attached to a point in the agentic loop, can gate that moment. If the hook finds the condition failing, it exits with code 2, and that blocks the end of the turn. The event to attach it to is Stop. For the moment a sub-agent completes its work, the counterpart event is SubagentStop.